Between 8 and 12 charts belong inside an earnings update report. Two follow quarterly progression, one for revenue and one for EPS; the other listed types show margin trends, revenue by segment, estimate revisions, valuation, and a summary of beats and misses. The count, the list and the requirement to embed them come from the equity-research earnings command in Anthropic's GitHub repository anthropics/financial-services.